Matching the reach of one broad Zoom scope with the narrower Granular type can take more than one string. Combining `meeting:read:meeting:user` with `meeting:read:list_meetings:user` gives the equivalent of the Classic scope `meeting:read`. For account-wide meeting writes, `meeting:write:meeting:admin`, `meeting:write:settings:admin` and further Granular scopes together stand in for the Classic `meeting:write:admin`. The comparison comes from the OAuth skill of the Zoom plugin in the anthropics/knowledge-work-plugins repository.